A developer bringing Zoom meetings into an Unreal project works through five stages in order: initializing the plugin or wrapper as the project starts, initializing the SDK and authenticating on the JWT/signature path, joining or starting the meeting, handling in-meeting events through the wrapper's event interfaces, and finally cleaning up and releasing the session and its resources. This ordering is the "Core Sequence" of the Unreal lifecycle workflow document, a file in the Meeting SDK skill of the Zoom plugin at `partner-built/zoom-plugin` in Anthropic's knowledge-work-plugins repository on GitHub.